Anthropic says, in its October 22, 2026 article on folding subagents into the main agent loop, that proposed agent designs often follow a familiar progression. They include an intent classifier, a fixed multi-step reasoning pipeline, user-segment buckets, separate recommendation branches and a multi-agent orchestrator on top. The feedback on such designs is often that most of the structure was doing work the model no longer needed done for it. One clear system prompt, 4-5 thin data tools and firm output guardrails would cover most of the use case.